**When Inference hooks are on, every turn carries the full conversation**

Turning on Inference hooks for an organization removes one option for trimming request size on the Claude Messages API, and enabling HIPAA readiness does the same. The option is sending only new messages while the server remembers the earlier ones, which is what the `thread` field provides. That field belongs to the message threads beta (header `message-threads-2026-08-12`), and the beta doesn't support organizations with one or both of those settings enabled. The limit depends on the organization's configuration, so rewording a request won't lift it.